**Claude Opus 5.6 input is half the price of Claude Fable 5.2 input, so cached reads are half too?**

They come out equal, because a prompt cache read is billed as a percentage of the base input price and that percentage varies by model:

- **2.5%:** Claude Fable 5.2, Mythos 5.2, Fable 5.1 and Mythos 5.1
- **5%:** Claude Opus 5.6, Opus 5.5, Sonnet 5.6 and Sonnet 5.5
- **10%:** the general rate for other models

Claude Opus 5.6 reads cost 5% of $4, or $0.20 per million tokens. Claude Fable 5.2 reads cost 2.5% of $8, which is also $0.20. Look up the percentage for each model before comparing cache-heavy workloads.